A site reliability engineer inherits an Express.js server that receives Zoom events. He needs a URL that his monitoring can poll, so that he hears about a broken database before Zoom's periodic revalidation of the endpoint starts failing.

The Express.js webhook example in the partner-built Zoom plugin adds a `GET /health` route to help ensure uptime. A healthy server answers HTTP 200 with a status, a timestamp and the process uptime. An unhealthy one answers HTTP 503.

```javascript
app.get('/health', (req, res) => {
  const isHealthy = checkDependencies();

  if (isHealthy) {
    res.status(200).json({
      status: 'ok',
      timestamp: new Date().toISOString(),
      uptime: process.uptime()
    });
  } else {
    res.status(503).json({
      status: 'unhealthy',
      timestamp: new Date().toISOString()
    });
  }
});

function checkDependencies() {
  // Check database connection, external APIs, etc.
  return true;
}
```

`checkDependencies()` is only a placeholder that always returns `true`, so the engineer has to fill in real checks of the database connection and external APIs.